Delete project and Delete file are the two Compliance API endpoints (Claude Enterprise only) that remove a project in the new projects experience or one of its attachments. Neither is certain to remove a user's original upload. When a user attaches a file to a message in such a project, the project holds its own copy of that file. Deleting the project, or deleting that copy, can leave the file that the user uploaded.